**Q: We tried changing effort on a single message in a Claude Sonnet 5.5 conversation and got a 400. We send `between_tools`. What's wrong, and should we edit the top-level `effort` instead?**

The error comes from your thinking setting:

```
thinking: {"type": "between_tools"}
```

That setting runs Claude Sonnet 5.5 without up-front thinking, and per-message effort changes return a 400 error with it. They need adaptive thinking, so switch to that if effort has to vary within a conversation.

Editing the top-level `effort` value between requests has a cost of its own: it invalidates the prompt cache. A per-message effort change, which is in beta, keeps the cache. Each change holds for every later turn until another replaces it, so to boost one hard question, add a change before it and another change back after Claude answers.